**Checking on a batch when all I saved was its ID**

*One process submits Claude message batches and stores the ID. A different C# process needs to look up whether a batch has finished. What call does that, and what field do I read?*

Pass the ID to `client.Messages.Batches.Retrieve`. In the Anthropic C# SDK, that method fetches the current state of a message batch. Then read `ProcessingStatus` on the returned object: the batch has finished processing when the value equals `"ended"`.

```csharp
// batchId is the batch.ID value saved at creation
var batch = await client.Messages.Batches.Retrieve(batchId);
if (batch.ProcessingStatus == "ended")
{
    Console.WriteLine("Finished processing");
}
```

The value to compare against is exactly `"ended"`. With any other status, call `Retrieve` again later, and read the results with `ResultsStreaming` once the status is `"ended"`.